# Design Note: Storing Nulls from the Per-User Cost Report

**Context.** We load rows from the legacy Claude Enterprise endpoint `GET /v1/organizations/analytics/user_cost_report` (API key scope `read:analytics`) into a table. A null in that response can mean "not requested" or "no value exists", so each load records its `group_by[]` and `bucket_width` settings beside the rows.

**`ending_at`: nullable timestamp.** The row-level field is filled only when `bucket_width` is set. It is then the RFC 3339 end of the UTC bucket, one `bucket_width` after `starting_at`, and it is exclusive, so range comparisons use "less than".

**`slack_channel_id`: nullable text.** It appears only when `slack_channel_id` is in `group_by[]`. Even then a null does not prove the usage came from outside Slack, because some Claude Tag (Claude in Slack) usage has no channel recorded, and usage recorded before channel attribution was enabled has none either.

**`claude_tag_user_id`: separate column, never joined to `actor.user_id`.** It is a Slack user ID such as `U0123ABCDEF`, not a claude.ai user ID, and it needs its own `group_by[]` entry. Non-Claude Tag usage is null. So is Claude Tag usage not attributed to one user, for example `monitoring`, and `proactive` usage Claude initiated. Sums over identified Slack users can fall short of the Claude Tag total.

**`rbac_group_id`: stored verbatim.** The RBAC group (team) ID is populated only when grouped by. Its tagged `rbac_group_...` form matches the activity resources, which gives each team a single ID across resources and a value that round-trips into the `rbac_group_ids[]` filter.

**`actor.email_address`: nullable, not a key.** Most former members still have an address, but it can be withheld for them. Deleted accounts and system-minted service accounts return null.